Claude Tag transcript deletion is triggered by four events, not by a default retention period, which these transcripts lack. The events are removal of the channel from Claude Tag (apart from what a channel removal leaves), deletion of the channel in Slack, disconnection of the Slack workspace or Enterprise Grid, and uninstalling the Slack app from a workspace. Taking the organization-wide installation off an Enterprise Grid deletes none of them. Claude Enterprise organizations should export needed transcripts through the Compliance API before a channel removal or workspace disconnection.